A TypeScript program may need to show Claude's text while it streams in and still hold the finished message at the end. The Anthropic TypeScript SDK covers both needs with one stream object:

```typescript
const client = new Anthropic();

const stream = client.messages
  .stream({
    max_tokens: 1024,
    messages: [{ role: "user", content: "Hello, Claude" }],
    model: "claude-opus-5-6"
  })
  .on("text", (text) => console.log(text));

const message = await stream.finalMessage();
```

The `"text"` handler deals with incoming text, while `finalMessage()` resolves to the accumulated result. The helper that supplies these handlers and the accumulation is `client.messages.stream(...)`.